When a member hits a usage limit, an organization setting determines whether Claude Duet's scheduled morning briefs and check-ins may draw on usage credits. Until that setting is set, the organization's default applies, which the Compliance API shows as null in `previous_value` on the first recorded change. The entry appears in organization settings activities under the type `claude_duet_proactive_usage_credits_enabled`.

```json
{
  "type": "claude_duet_proactive_usage_credits_enabled",
  "previous_value": null,
  "current_value": true
}
```